**Should I pass my Zod object straight into `output_config.format` when calling Claude from TypeScript?**

Wrap it first. For JSON outputs, the structured-outputs feature that sets the format of Claude's response, the Claude TypeScript SDK provides `zodOutputFormat()` in `@anthropic-ai/sdk/helpers/zod`. Send the wrapped schema to `client.messages.parse()`:

```typescript
import { z } from "zod";
import { zodOutputFormat } from "@anthropic-ai/sdk/helpers/zod";

const ReviewSchema = z.object({
  product: z.string(),
  recommended: z.boolean()
});

const client = new Anthropic();

const response = await client.messages.parse({
  model: "claude-opus-5-6",
  max_tokens: 1024,
  messages: [{ role: "user", content: "Summarize this review: The kettle boils fast, and I'd buy it again." }],
  output_config: { format: zodOutputFormat(ReviewSchema) }
});

console.log(response.parsed_output);
```

The work is split in two: `zodOutputFormat()` transforms the schema, while `parse()` validates the reply and puts the result in `parsed_output`, typed to match `ReviewSchema`.